**Q: I saw `--model '{id: claude-opus-5-6}'` in a teammate's `ant` script. That isn't valid JSON. Is it a typo that happens to work?**

It's intended syntax. The `ant` CLI, which exposes Claude API resources as shell subcommands, treats request fields in two ways. A scalar field maps directly to a flag, as with `--name "Research Agent"`. A structured field, such as the `model` object on the beta `beta:agents create` command, accepts either relaxed YAML, where keys need no quotes, or strict JSON. Your teammate used the first form, and both of these are accepted:

```sh
ant beta:agents create --name "Research Agent" --model '{id: claude-opus-5-6}'
ant beta:agents create --name "Research Agent" --model '{"id": "claude-opus-5-6"}'
```